**Q: Connected to my server in the MCP Inspector web UI. How do I drop the OAuth login and the session in one go?**

Use **Clear OAuth state and disconnect**, which is in the Connection Info panel of the MCP Inspector web client. It applies to the active server: it clears that server's stored OAuth state and disconnects it. The web client asks you to confirm first and says whether the grant will be revoked too. Clearing revokes the grant at the authorization server unless that server's **Revoke tokens on clear** setting is off. Keep in mind that the Inspector shares tokens on disk between its web, CLI and TUI clients.